**Questions and answers: the Code with Claude discussion with Clay, Emergent and CFO Silvia**

**Which Code with Claude session brings these three companies together?**
Its title is "Building AI-native: what three founders bet on and what they'd change."

**Who represents each company?**
Clay is represented by Varun, Emergent by Madhav, and CFO Silvia by Shain.

**What format does the session use?**
It is a discussion among the three, and its description on claude.com invites people to "sit in on" it.

**What are the bets that the title refers to?**
The description's opening sentence names two, and it says that every AI-native founder is making them at once. One bet is on the product that the founder is building. The other is on where the models will be in six months.

**Whose claim is the two-bet idea?**
It comes from the session's description, which applies it to every AI-native founder. The description does not attribute the sentence to Varun, Madhav or Shain individually.

**What ground is the discussion meant to cover?**
The three are to talk about the calls that defined their companies, meaning the decisions that shaped them. They are also to discuss how they are choosing what to ship next while the frontier, the leading edge of AI model capability, keeps moving.